Compared with its predecessor, Claude Fable 5.2 lowers the base price while keeping several specifications unchanged:

| Model | Input / output per million tokens |
| :-- | :-- |
| Claude Fable 5.2 | $8 / $40 |
| Claude Fable 5.1 | $10 / $50 |

Both models have a 1M-token context window, 128K max output, adaptive thinking that is always on, a default `effort` of `high` on the Claude API, and a June 2026 reliable knowledge cutoff.